A parks department owner named Dele counted his staff roster, compared it with what Claude for Government showed for one seat tier, and found the two numbers didn't match. He wondered whether he was reading the wrong column.

The **Seats** page in Claude for Government lists two values for each seat tier. **Assigned** is how many of the organization's users are on that tier, and it includes only active users. **Limit** is the number of seats the organization has been allocated for that tier. If Dele's roster includes people who are not active users, they won't appear in **Assigned**, which can explain a lower figure. To see how much room remains, he compares **Assigned** with **Limit**: a tier showing 38 assigned against a limit of 40 has two seats free. A self-managed tier may show no limit at all.